Two recordings sit on a podcast producer's list: an interview saved on his laptop and a panel discussion that his team posted to YouTube last month. He wants short segments from both, and he wants to check what was actually said in each one. The OpusClip plugin for Claude accepts either kind of input. A user submits a video file or a YouTube URL for AI clipping, meaning the automatic cutting of a long video into short clips. The producer can hand over the interview as a file and the panel as a link. Once the clipping is done, he can read the resulting clips and their transcripts. OpusClip's listing states that it works on the footage the user provides, so the material for his clips comes from those two recordings.